`enforcement_actions`, `enforcement_status` and `policy_attestations` are response fields of the Claude API's beta Create User Profile endpoint. In Anthropic's example, the new profile has an empty action list, the status `unrestricted` (no enforcement action is open) and an empty attestation map. Its creation and update times match. Without the `platform-efs-attestation-2026-11-05` beta header, `policy_attestations` can be `{}` whatever the profile holds.

```json
{
  "created_at": "2026-03-15T10:00:00Z",
  "enforcement_actions": [],
  "enforcement_status": "unrestricted",
  "policy_attestations": {},
  "updated_at": "2026-03-15T10:00:00Z"
}
```